**Q: How would I tell where a Twinkle Hub answer came from, and whether I'm reading an official record or something the service wrote?**

The Twinkle Hub listing in the Claude marketplace makes two commitments on this. First, it says "Every response states its source and licence," so the origin of the data and the licence it falls under come with each result.

Second, the listing says that content Twinkle Hub generates itself is labelled and is never presented as an official record. By the listing's account, the label is what separates the service's own content from the government and parliamentary open data that it indexes.